**Q: Got "Couldn't resume the session." in Claude Code. What should I try, and in what order?**

Start with a retry, using the session ID shown in the message:

```bash
claude --resume <session-id>
```

If that fails the same way and you're on a version before v2.1.285, update and then resume again:

```bash
claude update
```

Those earlier versions fail the resume when the saved transcript contains an entry they can't read. If the retry fails again, run `claude` to start a new session.

The error means Claude Code couldn't read or process the saved transcript of the session you chose in the `claude --resume` picker, so it exited with code 1.